**"Prompting Claude for 'JSON mode'" (Claude Cookbook)**

"Prompting Claude for 'JSON mode'" is a Claude Cookbook recipe by Alex Albert, published on March 3, 2024. It demonstrates prompting techniques that get reliable JSON out of Claude without constrained sampling: parsing the JSON out of a reply with code, prefilling the assistant's response, cutting off trailing text with a stop sequence, and wrapping each JSON item in tags. The notebook is written in Python and runs on the legacy model `claude-haiku-4-5`, since its prefill technique is rejected with a 400 error by current models.